A gardening encyclopedia has Claude research each plant through long chains of lookups and page reads. With live calls, the work often halts midway and has to be nudged along, although nobody needs the articles until the next day.

Those halts are `stop_reason: "pause_turn"` responses, which mean that the server-side agentic loop running server tools such as web search and web fetch returned before the turn completed. Claude's Message Batches API fits this workload. It processes requests asynchronously and has no open connection to maintain, so its loop can run more iterations in a turn than a synchronous Messages API request before returning `pause_turn`.

The developer can submit each plant's research request as an entry in a Message Batch. Pauses remain possible there, so the pipeline still checks each result's stop reason and continues paused turns by sending the paused assistant content in a follow-up request.